A wealth adviser has a client who is enthusiastic about one stock. Ahead of the earnings call, he wants both the optimistic view and the strongest arguments against it.

Two Kensho Grounding `search` queries in Phase 4 of the `earnings-preview-single` skill (S&P Global plugin, anthropics/financial-services repository) gather these views:

```
[TICKER] analyst ratings price target upgrades downgrades
[TICKER] risks bear case concerns investors
```

From the first, Claude is told to record recent upgrades and downgrades, the price target range, and summaries of the bull (optimistic) and bear (pessimistic) theses. From the second, it records key debates, bear arguments and swing factors for the upcoming print, meaning the earnings release. The skill says not to skip either query, and Claude appends the results of each one to `/tmp/earnings-preview/kensho-findings.txt` immediately after it returns.